Results for a Claude API message thread, where later calls (continues) send only new messages, report three figures together. Time to first token (TTFT) is taken over the calls after a conversation's first, with failed continues and retries included. Request bytes per call sit beside it, because bytes vary far less than seconds. The third figure is the count of large requests after the first call.